New hires at a web agency keep messaging Priya whenever the team's build command refuses to go ahead, because they cannot tell what went wrong. She maintains the Claude Code plugin and wants a failed check to come with usable guidance.

The `build-env.md` example in the plugin-dev plugin's command-development skill (anthropics/claude-plugins-official) illustrates graceful failure handling with helpful error messages. After checking the environment argument, the build script and the configuration file, it closes with instructions for the failure case:

```markdown
If validations fail:
- Explain which validation failed
- Provide expected values/locations
- Suggest corrective actions
- Document troubleshooting steps
```

These four lines tell Claude to identify the failed validation, state the expected values or locations, suggest how to correct the problem, and write out troubleshooting steps. Priya can place the same block at the end of her own command.